**Q: We write our backend in Python. Which part of the AgentMail plugin helps with coding directly against AgentMail, and how much of it does it reach?**

Use the component named `agentmail`, which is part of the AgentMail plugin in the Claude marketplace. It is for building with the AgentMail SDK, in either TypeScript or Python, so your Python backend is covered. The workflows it handles span inboxes, messages, threads, drafts, attachments, domains, allow/block lists, pods, webhooks and WebSockets. Programmatic agent sign-up is included as well. The component shares its name with the plugin but is only one of the plugin's six components.